**Q: We gave our old model a generous thinking budget, so `high` effort must be the match on Claude Sonnet 5.6, right?**

You can't infer that from the size of the budget. There is no fixed mapping from a `budget_tokens` number to an effort level, so a large budget doesn't translate to `high` by rule. Claude Sonnet 5.6 rejects thinking budgets with a 400 error and uses adaptive thinking instead, where `output_config.effort` controls how much the model thinks.

Find the level by testing. Send `thinking: {"type": "adaptive"}`, start with effort at `medium`, and try two or three levels on your own workload. The available values are `max`, `xhigh`, `high`, `medium` and `low`. Your results might point to `high`, but the comparison should decide that.